Six problems turned up in Grace's inventory service, and she asked Claude to work through them. Out of habit she opened a notes file to tick off which ones were handled.

She ran `/code-review` in the Claude Code desktop app, a host application that requests the findings list. There Claude reports findings through the `ReportFindings` tool instead of as text in the reply, and the list tracks progress for her. When Claude fixes reported findings later in the session, it reports them again. Claude Code then marks each finding in the updated list as fixed, skipped, or no change needed.

Grace can read the updated list to see which of the six were skipped. In a terminal session, or a `-p` run with text or JSON output, the findings come as reply text.